The Mercury plugin for Claude includes two treasury tools and two investment tools. The treasury pair is getTreasury and getTreasuryTransactions, and the investment pair is getInvest and getInvestActivity. The plugin connects a user's Mercury account to Claude so that the user can analyze finances, organize transactions, and set up payments and transfers for approval in Mercury.